Grouped by family, the on-demand compaction list shared by Claude Models on Google Cloud (Anthropic managed and Google managed) and Microsoft Foundry (hosted on Anthropic) holds three Fable models, three Mythos models, six Opus models, four Sonnet models and one Haiku model, Claude Haiku 5.5. The total is 17. On-demand compaction is a beta feature of the Messages API in which Claude returns a summary in place of a reply when the application asks for one.